**Code review: a benchmark runner for Claude with server-side code execution**

The submitted Python code calls `claude-sonnet-5-5` through the Anthropic SDK's beta messages stream with the `code_execution` server tool, and it is meant for a full benchmark run. These are the lines under review:

```python
client = anthropic.Anthropic()

# inside sample(), after each response
messages.append({"role": "assistant", "content": final_text})

# driver
results = [sample(q["problem"]) for q in questions]
```

**Comment 1: retry count.** The client is left at the SDK's default of 2 retries. Over a full run, a short overload could then cost a question its whole score. The Claude Cookbook's agentic search harness passes `max_retries=20` to `anthropic.Anthropic`.

**Comment 2: container.** Nothing carries the code-execution container, the sandbox in which Claude's code runs, into the next call. Its ID has to be sent back for state to survive across turns.

**Comment 3: assistant turn.** Only the text is appended. The cookbook's loop sends back every content block, then trims history that precedes the newest compaction block, since the server discarded it when compacting. Both fixes look like this:

```python
if getattr(response, "container", None) is not None:
    request["container"] = response.container.id
messages.append({
    "role": "assistant",
    "content": [b.model_dump(exclude_none=True) for b in response.content],
})
messages[:] = truncate_to_last_compaction(messages)
```

The helper `truncate_to_last_compaction` returns the original user prompt followed by everything from the last compaction block onward.

**Comment 4: error isolation.** One `stop_reason="refusal"` or unrecoverable error would end the entire run. Each question needs its own try/except that records a zero and moves on:

```python
for q in questions:
    try:
        r = sample(q["problem"])
        f1 = grade_response(client, GRADER_MODEL, q, r["text"])["f1"]
    except Exception:
        f1 = 0.0
    rows.append({"id": q["example_id"], "f1": f1})
```

In this snippet `sample` runs one question to completion, and `grade_response` is the cookbook's helper that scores the answer.